**Tool call truncated halfway, other runs too slow. Same fix?**

*Our Claude agent has two failure modes: sometimes a long response ends partway through a tool call, and sometimes the turn needs longer than a request lasts.*

Both fit Resumable Messages, a beta Claude API feature in which one assistant turn spans several requests linked by a resumption token. It is meant for three situations:

1. A turn needs more output than a single request allows.
2. A turn needs more time than a single request allows.
3. Long responses break off mid-sentence or mid-tool-call.

Your truncated tool calls are the third case and your slow turns are the second. The feature targets long responses, and a short one might not receive a token.